An interactive-fiction app on Claude Fable 5.1 edits the request's top-level effort whenever a scene turns from puzzle to banter. Replies barely seem to change.

On Claude Fable 5.1, a top-level change steers the model less reliably, because it tends to stay consistent with its earlier replies, and such a change can invalidate all or part of the cache. Per-message effort is the better tool: keep the top-level value, append an empty-content `system` message with `output_config.effort`, and send the beta value `mid-conversation-output-config-2026-07-01`.

Fable 5.1 supports this Messages API beta on every listed platform but one. It works on the Claude API, both Google Cloud options, Microsoft Foundry (hosted on Anthropic), Claude Platform on AWS, Amazon Bedrock and Amazon Bedrock (`bedrock-runtime`, beta value in the body's `anthropic_beta` array). Microsoft Foundry (hosted on Azure) does not list it.